**Q: I usually have three or four Claude Code terminals open. Can they talk to each other, or am I stuck copying notes between them?**

They can. Claude Code has cross-session messaging, which lets Claude list your other Claude Code sessions and deliver a text message to one of them. The target can run on the same machine, on another machine, or in the cloud. If a change in one session breaks what another is building on, Claude can warn that session before you spot the problem. If one session settles a question that another is blocked on, Claude can send the answer across. You need Claude Code v2.1.224 or later on macOS and Linux (including WSL 2), or v2.1.234 or later on native Windows, and provider requirements also apply.